The Java SDK led Anthropic's Java, Ruby and Go SDKs for the Claude API out of beta, with its first stable release on March 31, 2025. The Ruby SDK, which had launched in beta on April 9, 2025, followed on May 21, 2025. The Go SDK reached its first stable release one day later, on May 22, 2025, after moving from alpha to beta on March 31, 2025.